`/workspace` files and Files API outputs are the two file categories that a database restore endangers in self-hosted Claude Managed Agents. A session created since the backup loses its `/workspace` files unless an operator copies them. Files API outputs written after the backup are lost, so any that matter have to be downloaded, and the download must happen while the new release is still running.